An operations engineer leaves a migration agent running overnight. In the morning the log shows a long silence, and his monitor could not tell whether the job had hung or was waiting for a usage limit to reset.

The job uses unattended retry in the Claude Agent SDK for TypeScript, controlled by `CLAUDE_CODE_RETRY_WATCHDOG`. Version 0.3.280 improved what it reports. A usage-limit wait emits a `rate_limit_event` as the wait begins, marked `rejected` and carrying `resetsAt`. In addition, `api_retry` heartbeats continue while sub-agent work waits.

On 0.3.280 or later, his monitor can listen for `rate_limit_event`, read `resetsAt` and show when the limit resets. It can also treat continuing `api_retry` heartbeats as a sign that the session is alive while its sub-agents are held up.